A resume-writing service offers a paid "rush" option that sends requests to Claude Opus 5.5 on the Claude API with `speed: "fast"`. One afternoon, rush orders fail with `429` errors while regular orders to the same model go through. The developer compares usage with the standard limits and finds plenty of room.

Those are the wrong numbers to check. Requests with `speed: "fast"` use fast mode, which has a dedicated rate limit separate from standard rate limits. The organization's fast mode limits appear on the Rate limits page in the Claude Console.

Exceeding the fast mode rate limit returns a `429` error with a `retry-after` header that says when capacity is available, so the rush queue can wait that long and resend. A `429` can also come from fast mode's ramp limits after a sharp increase in usage. On Claude Models on Google Cloud (Google managed), Google Cloud manages rate limits and quotas.